A company that sells help-desk software uses Claude Platform for an employee knowledge assistant. The product manager hears that the company is applying for Anthropic's safeguards program and asks a developer to add it to the pricing page as something every customer gets.

The developer should hold that change. Enterprise Frontier Safeguards (EFS), currently in beta, is for the organization's internal use only. The employee knowledge assistant fits within that limit, since only staff use it.

Passing EFS on to customers is a different matter. A company can offer EFS to its customers only if Anthropic approves it to do so. Until the help-desk vendor has that approval, it should plan EFS around internal work such as the knowledge assistant and leave it out of what it promises customers.